`ZM_RTMS_CLIENT` and `ZM_RTMS_SECRET` are the two environment variables that the Zoom RTMS SDK requires; they hold the client ID and the client secret. The partner-built Zoom plugin's RTMS SDK quickstart (anthropics/knowledge-work-plugins) also lists two optional webhook settings: `ZM_RTMS_PORT`, the webhook server port, shown as 8080, and `ZM_RTMS_PATH`, the webhook endpoint path, shown as `/webhook`.

```bash
# Required
ZM_RTMS_CLIENT=your_client_id
ZM_RTMS_SECRET=your_client_secret

# Optional
ZM_RTMS_PORT=8080           # Webhook server port
ZM_RTMS_PATH=/webhook       # Webhook endpoint path
```